Three bash calls in a response mean three results, and all three travel back in a single `user` message, the next one in the conversation. The pairing is strictly one to one with the Claude API bash tool: each `tool_use` block, in which Claude names a command, gets its own answer carrying that block's ID and the command's output. The answer is a `tool_result` block:

```json
{
  "type": "tool_result",
  "tool_use_id": "toolu_01A09q90qw90lq917835lq9",
  "content": "analysis.py\nprocess_data.py\n"
}
```